**`input_transformations` is not an all-or-nothing test signal**

`input_transformations` is the Claude API array (beta header `thinking-binding-controls-2026-08-01`) that reports dropped or invalid thinking blocks, and some of its entries are normal. After a model switch, entries with `model_binding_mismatch` or `organization_binding_mismatch` are expected, so asserting that the array is empty fails a healthy session. A preserved-thinking test should select on the reason, as in this Python check of a beta Messages response:

```python
entries = response.input_transformations or []
failures = [entry for entry in entries if entry.reason == "prefix_binding_mismatch"]
assert not failures
```